### `requests` and `httpx` timeouts in Managed Agents polling

`requests` and `httpx` are the less preferred way to poll Claude Managed Agents session events, and the Anthropic Python SDK is the recommended one. The trap lies in their timeout settings. Neither `timeout=(5, 60)` nor `httpx.Timeout(120)` limits how long a whole call may take. Each is a per-chunk read timeout, meaning that the clock restarts whenever a byte arrives, so a response that trickles in can block forever. The SDK's polling call looks like this:

```python
events = client.beta.sessions.events.list(session_id=session.id)
```